**Sent one field, got several back**

A wedding planning platform's sync script compares what it sent with what the server stored. After it permits Claude to reach a status host, the comparison flags differences the developer never asked for.

Those are defaults. Creating an allow domain entry in a Claude Tag Bundle with only `match={"hosts": ["status.example.com"]}` and `action={"type": "allow"}` returns the entry with its `apr_` ID and the remaining match fields filled in:

```json
{
  "type": "bundle_domain",
  "id": "apr_01Tk7mWb4XcQ9dF2yLs8Vn3e",
  "bundle_id": "capp_011CZkZjLP1cWxj5EtMmdgbq",
  "match": {
    "hosts": ["status.example.com"],
    "ports": [443],
    "methods": ["GET", "HEAD", "OPTIONS"],
    "path_patterns": null,
    "condition": null
  },
  "action": { "type": "allow" },
  "read_only": false,
  "created_at": "2026-12-16T10:12:45Z",
  "updated_at": "2026-12-16T10:12:45Z"
}
```

The script should expect port 443, those three methods, and the two `null` values. This response comes from the Claude Tag API, which is in beta and restricted to Claude Enterprise organizations.